**`sandbox_egress_restricted`**

`sandbox_egress_restricted` is one of the error codes of the Create Plugin endpoint in the Plugins API, and its HTTP status is 403. Create Plugin, `POST /v1/organizations/plugins`, creates an organization-owned Plugin and its first version from uploaded files. When this error occurs, the code is the value of `error.details.error_code` in the response body. The Plugins API is offered to Claude Enterprise organizations only and is unavailable to Claude Platform (Claude Console) organizations and to organizations with HIPAA readiness enabled.